Oleg wrote several pages of guidance for his payments integration and saved the most important warning for the last paragraph. In Claude Code, that warning seems never to have been read.

His integration is a Model Context Protocol (MCP) server, and Claude Code cuts long text from servers. Claude sees only what comes before the cut. From v2.1.296, the defaults are:

| Text | Limit |
| :- | :- |
| Server instructions | 4,096 characters |
| Description of a tool that loads upfront | 4,096 characters |
| Description of a tool loaded through tool search | 16,384 characters |

Tool search is the feature that defers tool definitions until Claude needs them. Oleg should shorten his text and move the warning near the start. On v2.1.280 or later, `CLAUDE_CODE_MAX_MCP_DESCRIPTION_LENGTH` sets one number for both limits in a session. Text from some Anthropic-hosted servers at `api.anthropic.com` reaches Claude in full.